**Q: One of our feature risk assessments from the Product Counsel plugin had no discussion of regulators. My guess is that part is optional. Is that so?**

Your guess is right. In the `feature-risk-assessment` skill from the `product-legal` plugin in Anthropic's claude-for-legal repository, the regulatory landscape part is included only if a regulator is actively interested in the space the feature occupies.

When that condition is met, the part addresses three things. First, it identifies which regulator is involved and what that regulator has recently said or done. Second, it considers how the feature would look to that regulator. Third, it asks whether the company would rather the regulator hear about the feature from the company itself or from a headline.